**Q: I'm preparing a JSON body to upload a Skill to the Claude API. Which key should hold the file contents?**

The body isn't JSON for this call. The Claude API's Create Skill endpoint, `POST /v1/skills`, takes its body parameters as form-data, so the request uses `Content-Type: multipart/form-data`. The Skill's files go in the parameter named `files[]`, which is an array of files. With curl, you attach a file as a form field using `-F`:

```bash
curl https://api.anthropic.com/v1/skills \
    -H 'Content-Type: multipart/form-data' \
    -H 'anthropic-version: 2026-10-21' \
    -H "Authorization: Bearer $ANTHROPIC_API_KEY" \
    -F 'files[]=@/path/to/file'
```

The square brackets are part of the parameter name, so write `files[]` exactly. All uploaded files must share one top-level directory with a SKILL.md file at its root.